**Q: We call Claude directly today but may deploy through AWS or Google Cloud. Where can we use web search from both the Messages API and Managed Agents?**

Three platforms offer the web search tool through both APIs:

- Claude API
- Claude Platform on AWS
- Claude Models on Google Cloud (Anthropic managed)

On each of them, web search is available on all models, in the Messages API and in Managed Agents alike.

Check which Google Cloud offering you are choosing. The Anthropic-managed one is on this list. The Google-managed one offers only the basic `web_search_20250305` tool, through the Messages API and without dynamic filtering, the feature in which Claude runs code to filter search results. Where dynamic filtering is offered, it works with Claude 4.6 and later models and Claude Mythos Preview.